A school district's technology director has decided against a tool that several teachers asked to use with Claude. He is unsure whether to say "not now" or to close the door so the same ask stops coming back.

The beta Organization endpoints of the Claude API support both through one call:

```
POST /v1/organizations/connector_requests/{directory_connector_id}/deny
```

This denies the organization's Connector Request for the directory connector named by `directory_connector_id`, and every member waiting on that connector is denied. Sent with `block`, the call goes further and also blocks the connector, after which members can no longer ask for it. So for a simple refusal of the current waiting teachers he leaves `block` out, and when he wants to stop future requests he includes it.